**Which requests need the compaction beta on Bedrock?**

*Experienced with betas, in a hurry:* I'm wrapping compaction on demand for Claude on Amazon Bedrock in a helper. Plan: attach the beta on the summarizing call only. Fine?

That plan falls short. Compaction on demand is in beta on `bedrock-runtime`, through the InvokeModel API (not Converse) and on supported models. When a request asks for a summary, the response contains one `compaction` content block. Every later request that includes this block has to send the `compact-2026-09-04` beta too, in the same way as the summarizing request did. A good rule for the helper is to attach `compact-2026-09-04` in two cases: when the request asks for a summary, and whenever the outgoing request carries a `compaction` block.